**Who Claude's bioRxiv connector is for**

Claude's bioRxiv connector, which searches and summarizes bioRxiv and medRxiv preprints, is intended for seven groups: academic researchers, grant reviewers and funding officers, journal editors and publishers, pharmaceutical and biotech scientists, science journalists and communicators, meta-researchers and bibliometricians, and PhD students and postdocs. For researchers in fast-moving areas, preprints provide a lead time of 3-12 months over formal publication.